Inference hooks reject several kinds of endpoint address for an AI security server, the HTTPS service a Claude Enterprise organization runs to return verdicts. A URL is refused if its host is `localhost` or an IPv6 address. Private, loopback, and carrier-grade NAT ranges are refused at connect time. Reverse-tunnel services such as ngrok are unsupported because Anthropic's network policy blocks them. Host the server on a domain you control.